Don't assume that tokens stop working the moment a person loses tester status. If your app obtained tokens when that person signed in with Claude, those tokens might remain usable up to their expiry. Keep this in mind when you remove an address from **Test users** on a Sign in with Claude app (beta) in the Claude Console.